An older integration might still attach a beta header when it sends a PDF for analysis of its text and visual content. That header stopped being necessary in the Claude API on December 17, 2024, when PDF support became available without one. Four other features made the same move that day: prompt caching, the Token counting API, the Message Batches API, and the Models API.